Sofia, a game developer on macOS, has confirmed that `~/.local/bin/claude` exists, yet her terminal still has trouble running Claude Code. She printed her PATH, the directories her shell searches for programs, and got one long colon-separated line that is hard to read.

On macOS and Linux, a short pipeline splits that line into entries and keeps only an exact match for the Claude Code install folder:

```bash
echo $PATH | tr ':' '\n' | grep -Fx "$HOME/.local/bin"
```

There are two outcomes. When it prints `/Users/you/.local/bin` or `/home/you/.local/bin`, with her own username, the folder is already in PATH, so Sofia moves on to checking for conflicting installations of Claude Code. When it prints nothing, the folder is missing, and she needs to add `~/.local/bin` to her PATH.